**Q: Event names for domain verification and org discoverability?**

The Claude Compliance API has three activity types for each topic.

For domains, `org_domain_add_initiated` records that verification was initiated, `org_domain_verified` that the domain was verified, and `org_domain_removed` that it was removed. The first marks only the start of verification, so look for `org_domain_verified` to confirm the result.

For discoverability, admin changes appear as `org_discoverability_enabled` (an admin enabled it), `org_discoverability_disabled` (an admin disabled it) and `org_discoverability_settings_updated` (an admin updated its settings).

Any of the six can go into the `activity_types[]` query parameter of `GET /v1/compliance/activities`.